Reading files, issuing bash commands and executing code all require a computer for Claude to work on. On Claude Platform a code execution environment supplies those three capabilities, on a machine equipped with Bash, Python and Node.js. Folders like `skills/pdf/`, `skills/nda-review/`, `skills/docx/` and `skills/bigquery/` are stored in its file system. Each of those folders is an Agent Skill, and the Skills architecture names the machine that holds them the agent virtual machine.